**Q: I missed the window and my subagent dropped off `/tasks`. As far as I know the transcript is unreachable now. Is that still the case?**

Not necessarily. In Claude Code v2.1.319 or later, you can reopen the transcripts of some subagents that have left the list. It doesn't cover every subagent, but here is how to look:

1. Run `/tasks` in the terminal.
2. If a detail view opens, press the key it labels `go back`.
3. Open the **Earlier in this session** row.
4. Press `Enter` on the subagent you want.

For context, a completed background subagent stays in `/tasks` for 30 seconds, or longer if you messaged it, while failed or stopped subagents leave the list.